**Q: Can I pass `"purple"` or a short code like `#63B` as my Workspace's color?**

No, neither is valid. The optional `display_color` parameter of the Claude API's Create Workspace endpoint (`POST /v1/organizations/workspaces`) is a hex color code that represents the Workspace in the Anthropic Console, and it must match the pattern `^#[0-9A-Fa-f]{6}$`. That means a `#` followed by exactly six hexadecimal digits, in upper or lower case, with a maximum length of 7 characters. Color names and three-digit shorthand don't fit the pattern. This one does:

```json
{
  "name": "Workspace Name",
  "display_color": "#6C5BB9"
}
```